An EFS request, meaning a Claude request covered by Enterprise Frontier Safeguards on Amazon Bedrock, has three requirements. It goes to the `bedrock-runtime` endpoint in the Region of the end customer's project, it names that project, and it names the user profile linked to the project. The two omissions fail differently. Leaving out the profile, or sending a different one, produces a 400 error. Leaving out the project can produce no error at all, because the request can be served without EFS.